An opening balance sheet, a notary matter and a Transparenzregister (transparency register) entry are the three formation items Claude can prepare for a German GmbH or UG. The tools bearing their names are `create_eroeffnungsbilanz`, `create_notar_vorgang` and `create_transparenzregistereintrag`. They are provided by Legistry, whose connector in the Claude marketplace lists these tasks under Gründung, meaning formation.